**Q: STDIO or StreamableHTTP for an MCP server? Which one's better?**

The choice depends on your situation. Pick a Model Context Protocol (MCP) transport, the channel that carries messages between client and server, by looking at three things: deployment requirements, functionality needs, and scaling constraints. STDIO communicates over standard input/output streams and serves local development. StreamableHTTP works over HTTP and is more complex, including the question of when to sacrifice features for scalability, for example by using stateless HTTP to scale horizontally with load balancers. Claude Academy's course "Model Context Protocol: Advanced topics" covers both transports in its "Transports and communication" section.